**Q: Can I merge "accuracy" and "relevance" into one quality score for our Claude support chatbot? They sound like the same thing.**

Keep them apart, because they check different things and carry different targets. Response accuracy asks whether the general company and product information Claude gives is correct, judged against the information Claude was provided in context. Its target is 100 percent. Response relevance asks how well a reply addresses the customer's specific question or issue. Its target is 90 percent or above, and LLM-based grading (having a language model rate the responses) lets you score it at scale.

Suppose a customer asks about roadside assistance and Claude recites the correct business hours. That reply is accurate and still scores poorly on relevance.